Claude Mythos support for the browser and computer use SDK toolsets (beta, Python and TypeScript) differs by version. Claude Mythos 5.1 and Claude Mythos 5 can drive a browser or desktop through the toolsets on the Claude API, both Claude Models on Google Cloud offerings, Microsoft Foundry (hosted on Anthropic) and Amazon Bedrock. Claude Mythos 5.2 is on those same platforms apart from Amazon Bedrock. Two platforms list no Mythos model for the toolsets: Claude Platform on AWS and Microsoft Foundry (hosted on Azure).